An audio engineer editing panel discussions wants two things from a bot: one combined track of the whole conversation and a separate track for each speaker. The Zoom Video SDK for Linux offers a delegate callback for each, as the video-sdk/linux skill in the partner-built Zoom plugin (anthropics/knowledge-work-plugins) shows. `onMixedAudioRawDataReceived` delivers the mixed audio of all participants. `onOneWayAudioRawDataReceived` delivers one user's audio and identifies that user through its `pUser` argument. Both pass an `AudioRawData*`, and the skill reads the PCM (raw audio sample) data with `GetBuffer()`, `GetBufferLen()` and `GetSampleRate()`.

```cpp
virtual void onMixedAudioRawDataReceived(AudioRawData* data_) override {
    char* buffer = data_->GetBuffer();
    unsigned int len = data_->GetBufferLen();
    unsigned int sampleRate = data_->GetSampleRate();
}

virtual void onOneWayAudioRawDataReceived(AudioRawData* data_, 
                                          IZoomVideoSDKUser* pUser) override {
    // Handle individual user audio
}
```

Both methods belong in the class derived from `IZoomVideoSDKDelegate`.